**Q: How do messages from Zoom end up in my callback? And what happens to events I never asked about?**

The example `ZoomWebSocketClient` in the Zoom plugin (partner-built, in Anthropic's knowledge-work-plugins repository) keeps a `Map` of handlers keyed by event name. Calling `client.on(eventName, handler)` stores your function under that name. Each incoming message is parsed as JSON, its `event.event` field is used to look up a handler, and the handler is called with `event.payload`:

```javascript
on(event, handler) {
  this.handlers.set(event, handler);
}
```

```javascript
this.ws.on('message', (data) => {
  const event = JSON.parse(data);
  const handler = this.handlers.get(event.event);
  if (handler) {
    handler(event.payload);
  }
});
```

Your callback therefore receives only the payload, not the whole message. When no handler is registered for an event name, the `if (handler)` check fails and the message is ignored.